**What `user_profile_already_linked` leaves out**

`user_profile_already_linked`, an error in Claude Platform OAuth linked billing (beta), reports that a connection between a Claude organization and a user profile already exists, but it doesn't name the profile holding that connection. Anthropic also doesn't show which organization a profile is linked to. After finding a profile marked **Linked** on the User profiles page, the developer therefore has to confirm with the customer that the linked organization is theirs.